# Worked example: listing what an archived agent was equipped with

A developer archives a Managed Agents agent with the beta Claude API call `POST /v1/agents/{agent_id}/archive` and wants a short inventory of the agent's skills, MCP servers and tools. The sample 200 response shows where each item lives.

The top level of that response contains `id`, `archived_at`, `created_at`, `description`, `execution_identity`, `mcp_servers`, `metadata`, `model`, `multiagent`, `name`, `skills`, `system`, `tools`, `type`, `updated_at` and `version`. The `id` reads `agent_011CZkYpogX7uDKUyvBTophP`. Three arrays matter for the inventory:

```json
{
  "mcp_servers": [
    {
      "name": "example-mcp",
      "type": "url",
      "url": "https://example-server.modelcontextprotocol.io/sse"
    }
  ],
  "skills": [
    {"skill_id": "xlsx", "type": "anthropic", "version": "1"},
    {"skill_id": "skill_011CZkZFNu9hAbo3jZPRgTmx", "type": "custom", "version": "2"}
  ],
  "tools": [
    {
      "configs": [],
      "default_config": {
        "enabled": true,
        "permission_policy": {"type": "always_ask"}
      },
      "type": "agent_toolset_20260401"
    }
  ]
}
```

**Skills.** Both entries have the same three keys: `skill_id`, `type` and `version`. The `type` separates them. `xlsx` is an Anthropic skill at version `"1"`, and `skill_011CZkZFNu9hAbo3jZPRgTmx` is a custom skill at version `"2"`.

**MCP servers.** One server is listed. It is named `example-mcp`, its `type` is `url`, and its address is in the `url` key.

**Tools.** The single entry is the toolset `agent_toolset_20260401`. Its `configs` array is empty, and its `default_config` has `enabled` set to `true` with a `permission_policy` of type `always_ask`.

The inventory therefore reads: two skills, one MCP server and one toolset.